Shared storage in a Claude artifact holds information that everyone who opens the artifact can see, such as the items in a shared tracker. Only some artifacts save information this way, so check whether an artifact uses shared storage before you enter anything sensitive. Open shared artifacts only when they come from people you trust, and handle someone else's artifact the way you'd handle a file from an unknown sender.